Two podcast producers disagree about what their Windows recording tool should keep. One wants a single track of the whole conversation. The other wants each guest on a track of their own. They ask their engineer whether either is possible.

Both are. The "Raw Audio Capture" example in the Zoom plugin, part of Anthropic's knowledge-work-plugins repository, says the Zoom Video SDK for Windows provides two audio capture modes. Mixed audio combines all participants into a single stream. Per-user audio gives a separate stream for each participant.

The example describes mixed audio as best for recording an entire session and per-user audio as best for transcription per speaker, and it notes that per-user audio requires special setup. Mixed audio arrives through `onMixedAudioRawDataReceived` and per-user audio through `onOneWayAudioRawDataReceived`, so the engineer picks the callback that matches the producer's choice.